**When I export memory from another AI service for Claude, wouldn't a tidy summary of my name and job be enough?**

Anthropic's recommended export prompt aims for much more than that, and it explicitly tells the other service not to summarize, group or omit entries. It asks for your words verbatim where possible and names these categories:

- instructions about how to respond (tone, format, style, "always do X," "never do Y")
- personal details: name, location, job, family, interests
- projects, goals and recurring topics
- tools, languages and frameworks you use
- preferences and corrections you've made
- any other stored context

Its last request is that the service confirm, after the code block holding the entries, whether the set is complete or some remain. Keep in mind that Claude's memory focuses on work, so it may not retain unrelated personal details.